**What can the claude-for-manufacturing downtime record say about the likely cause of a breakdown, and how is certainty expressed?**

Several optional diagnosis fields cover this. The `diagnosis_ref` field points to the ranked diagnosis that the record came from, `leading_cause` gives the top-ranked candidate as text, and `cited_work_orders` lists maintenance work orders supporting that cause. The boolean `pm_adjustment_proposed` records whether a PM (preventive maintenance) plan change was drafted. Certainty goes in the optional `leading_cause_confidence`, an enum of `high`, `medium` or `low`, never a bare percentage. From the worked example in the downtime record contract:

```yaml
diagnosis_ref: "diagnosis/2026-09-08/HAAS-VF4-02"
leading_cause: "Spindle bearing failure, accelerated by coupling misalignment"
leading_cause_confidence: medium
cited_work_orders: ["LMB-14022", "LMB-13781"]
pm_adjustment_proposed: true
```